**`--dpop` (MCP Inspector CLI)**

`--dpop` sender-constrains a server's tokens with DPoP (RFC 9449) for one run of the Model Context Protocol (MCP) Inspector CLI. For an ad-hoc server given by `--server-url`, this flag is the only way to enable DPoP. A server defined in a catalog differs: the entry's `oauth.dpop` setting applies on its own. The CLI refuses `--dpop` in combination with `--use-stored-auth`, because that flag injects a plain bearer token. To present a stored token with DPoP proofs, use `--stored-auth-only --dpop`.